A platform engineer named Tomasz has one setting that applies to all of an agent's built-in tools, but he wants web page fetching switched off regardless of what that shared setting says.

In the Anthropic Terraform provider, which is in public beta, the `anthropic_beta_bedrock_agent` resource describes a Managed Agents agent on Amazon Bedrock. Its `agent_toolset_20260401` toolset has a `default_config` that applies to every tool in the set, and a `configs` list of per-tool overrides. The `enabled` Boolean on a `grep`, `read` or `web_fetch` entry determines whether that tool is enabled and available to Claude, and it overrides `default_config`. Because the per-tool value wins, Tomasz sets it to `false` on `web_fetch`:

```terraform
tools = [{
  agent_toolset_20260401 = {
    configs = [
      { web_fetch = { enabled = false } },
    ]
  }
}]
```